An API key that Claude needs while a Claude Code cloud scheduled task runs shouldn't go in an environment variable when the environment is Anthropic-hosted, because every user of that environment can see its variables. The place for such a key is a network secret. One exception applies: certain requests are never given a secret. Cloud scheduled tasks in Claude Code, previously called routines, are a research preview feature.